**Claude Code says "login expires in 3 days". What does that mean, and what do I do?**

Your stored claude.ai login has a limited lifetime, expressed as two end dates, an earlier one and a later one. Claude Code begins showing a warning worded like `login expires in 3 days` on the earlier date. To renew, type this at the Claude Code prompt and sign in again:

```text
/login
```

You only see this warning when a claude.ai login is the credential Claude Code is actively using. A session running on something else, such as an API key or cloud provider credentials, doesn't show it.